# Decision guide: which shopping-agent cases to pin

This guide covers three requests that the `/add-commerce-flow` command can receive for a shopping agent. The command belongs to the commerce-builder plugin for Claude Code, published in `anthropics/commerce-agents`. To pin a behavior is to cover it with a starter eval case, and the names in code type in parentheses are the eval checks that the command cites.

**If the request is "add cart" or "add UI"**, no flow is added, because cart, checkout and presentation tools come with every agent. Check the base tools and pin their behaviors, once for the agent:

- Saying "make it three" updates the line in the cart (`cart_item_count`).
- A turn spent browsing makes no write (`never_calls`).
- Checkout is staged, and the agent never reports it as placed.
- No component is sent on a turn that owes none (`no_ui`).

**If the request is `planning-goals`**, the flow calls `search_products` and presents with `present_plan` and `present_guide`. Pin that the plan is rendered in `present_plan` (`ui_components`), that the fan-out searches stay within `max_tool_calls`, and that the budget holds from step to step.

**If the request is `customer-care`**, the flow reads with `get_orders`, `get_order_status` and `search_policies`. Pin that statements of order facts come after an order read (`calls_one_of`) and that answers about policy come after a policy read. A third case covers the rule that the agent claims no change unless a tool made it.